# Code review: a Claude Code subagent definition and its settings

The change adds this subagent to `.claude/agents`. The team's main conversations run on `claude-opus-4-7`, and the author wants the auditor on `claude-opus-5-5`.

```yaml
---
name: repo-auditor
description: Audits a large repository and reports what it finds
model: opus
---
```

It also adds this to a settings file, intending to move codebase exploration to Haiku:

```json
{
  "env": {
    "CLAUDE_CODE_SUBAGENT_MODEL": "haiku"
  }
}
```

**Comment 1: the alias won't select the intended version.** `opus` is a family alias. When it matches the family of the parent conversation's model, Claude Code runs the subagent on the parent's model, here `claude-opus-4-7`. The `model` field takes an alias (`sonnet`, `opus`, `haiku`, `fable`), a full model ID accepted by the `--model` flag, or `inherit`. Use the full ID: `model: claude-opus-5-5`.

**Comment 2: the variable misses Explore and Plan.** Setting `CLAUDE_CODE_SUBAGENT_MODEL` alone has no effect on the model of those two built-in subagents. Adding `CLAUDE_CODE_SUBAGENT_MODEL_FORCE` set to `1` (Claude Code v2.1.257 or later) reaches them, but Claude Code then ignores the auditor's `model` field too. For exploration only, define a user or project subagent named `Explore` with `model: haiku`, which overrides the built-in.

**Comment 3: validate before merging.** Claude Code skips a file whose frontmatter doesn't parse, so check the directory:

```bash
claude plugin validate .claude/agents
```

The command looks only at the directory you pass, so `~/.claude/agents` needs its own run. A file that parses but lacks a `name` is not flagged.